**Hallucinations in the grading rules themselves**

Generated text can contain invented details, and the criteria written to grade a Claude-powered app are no exception. A rule might claim that an API response includes a certain field when nobody has confirmed it. Before such a statement becomes part of the eval, compare it with the docs or the codebase. This verification step applies to every rubric criterion that states a checkable fact.